Priya builds a tutoring website and notices that two students on the same lesson page seem to get video that behaves differently. She wants to know how the video actually travels in the browser.

The HD video resolution guide in the Zoom plugin for Claude, a partner-built plugin in the anthropics/knowledge-work-plugins repository, explains that Zoom's web SDK has two video modes from v2 onward. WebRTC is the primary mode. It brings enhanced performance, adaptive bitrate and better congestion control. WebAssembly is the fallback mode. It relies on a custom Zoom codec, gives more reliable 720p and supports virtual backgrounds.

For Priya, this means one embedded session can run in either of two ways, each with its own strengths: WebRTC adapts to the connection, and WebAssembly delivers 720p more reliably.